# Timeline: From Startup to Teardown in a Zoom Meeting SDK macOS App

This timeline follows the core sequence given in the macOS Lifecycle Workflow reference of the Zoom plugin, which is kept under `partner-built/zoom-plugin` in Anthropic's knowledge-work-plugins repository on GitHub. SDK here means the Zoom Meeting SDK, the software development kit that the macOS app uses.

**Step 1: app startup and SDK initialization.** The app starts and the SDK is initialized. Every other step comes later.

**Step 2: SDK auth callback success.** The authentication callback succeeds. The reference places this after initialization and ahead of the choice between joining and starting.

**Step 3: join/start flow selection.** With the auth callback successful, the join flow or the start flow is selected.

**Step 4: meeting controller registration and in-meeting feature activation.** Both activities belong to one step, and both follow the selection made in step 3.

**Step 5: leave/end handling.** The sequence begins to close here, with the handling of a leave or an end.

**Step 6: SDK cleanup and process teardown.** This is the final step. It comes after leave/end handling and is numbered separately from it.

Two orderings are worth memorizing from the Zoom plugin's list. At the front, the order runs from initialization to auth success to join/start selection, and only then to controllers and features. At the back, leave/end handling precedes the cleanup of the SDK and the teardown of the process.